Someone on a game studio's build team pasted a connection secret into a shared chat channel. It is the secret that links their private asset-database MCP server to Claude, and the lead wants it replaced without cutting off the agents that are working right now.

The secret is the token of an MCP tunnel, the research preview feature of Claude Platform that routes traffic to MCP servers inside a private network. On the tunnel's detail page in the Claude Console, **Rotate token** invalidates the current token and issues a new one. Rotating requires the admin role in the organization.

Rotation leaves cloudflared connections that are already established in place; it does not sever them. The lead can therefore click **Rotate token**, redeploy the tunnel stack (the software running inside the studio's network) with the new value, and let the old connections drain. The rotation appears in the Compliance API activity log.